**`ANTHROPIC_DEFAULT_FABLE_MODEL`**

`ANTHROPIC_DEFAULT_FABLE_MODEL` is a Claude Code environment variable with two effects. It names the model that runs when someone selects `fable`, the alias meant for the hardest and longest-running tasks. It also supplies the model ID that Claude Code recognizes as a Fable model for automatic model fallback on third-party providers. Its value must be a full model name, or the identifier that your API provider uses in place of one.